The Claude Gateway Terraform (Cloud Run) example in anthropics/claude-code covers the same scope as sections 1–7 of the Google Cloud walkthrough for Claude Gateway. Its scope runs in this order:

1. APIs
2. Service account and IAM
3. Artifact Registry repo
4. VPC with Private Services Access
5. Private-IP Cloud SQL running PostgreSQL 16
6. Secrets
7. Cloud Run with Direct VPC egress

This is also the scope of `../setup.sh`, the shell script that the Terraform configuration mirrors.